A client that branches after each grading pass in Claude Managed Agents (beta) needs five cases. An outcome is a task with a rubric, worked on in an iterate, grade and revise loop, and each verdict falls into one of those cases. This Python function takes the event as a parsed JSON dict:

```python
NEXT_STEP = {
    "satisfied": "session goes idle; outcome finished",
    "needs_revision": "agent starts another iteration",
    "max_iterations_reached": "no more grading; possible final revision, then idle",
    "failed": "session goes idle; rubric does not match the task",
    "interrupted": "user.interrupt arrived during the outcome",
}

def next_step(event):
    if event["type"] == "span.outcome_evaluation_end":
        return NEXT_STEP[event["result"]]
```

The keys are the possible values of the `result` field on `span.outcome_evaluation_end`.